"Why do we need yet another standard?" the finance director asked Hannah, an IT manager who had proposed a common way to link the company's AI applications to its business systems. She needed an explanation that took under a minute and involved no jargon.

Hannah was proposing the Model Context Protocol (MCP), and the comparison that explains it is a USB-C port for AI applications. USB-C provides a standardized way to connect electronic devices. MCP does the same job in a different place: it provides a standardized way to connect AI applications, like Claude or ChatGPT, to external systems. Those systems can be data sources such as databases, tools such as search engines, or workflows such as specialized prompts. In practice, her team would create MCP servers, which expose the company's data and tools, and AI applications that support MCP would connect to them.